Grace chairs a community garden committee with a busy group text. She wants her Claude Code assistant in that chat, but only she and the treasurer should be able to set it off.

Each group entry in the iMessage plugin's `access.json` (Claude Code, anthropics/claude-plugins-official) has its own `allowFrom` array, which restricts triggers to the senders listed there. It is separate from the top-level key of the same name. An empty array means any member can trigger the assistant, still subject to `requireMention`, the setting that limits responses to messages matching a mention regex.

```jsonc
"iMessage;+;chat123456789012345678": {
  "requireMention": true,
  "allowFrom": []
}
```

Grace restricts it with the `--allow` flag, quoting the chat identifier because semicolons are shell metacharacters:

```
/imessage:access group add "iMessage;+;chat123456789012345678" --allow +15551234567,friend@icloud.com
```